**Comparison: 6-Month and 2-Year Outcomes in the Scientific-Problem-Selection Skill**

The scientific-problem-selection skill is a conversational framework in Anthropic's bio-research plugin (knowledge-work-plugins GitHub repository) that helps scientists decide which research problem to pursue. It cites Fischbach and Walsh's 2024 *Cell* paper "Problem choice and decision trees in science and engineering" as its foundational reference, and next to that citation it notes a basis in BIOE 395, a course taught at Stanford University. Beyond the outcomes it expects right after the workflow ends, the skill describes two later checkpoints.

| | 6-month horizon | 2-year horizon |
|---|---|---|
| Number of outcomes | Three | Four |
| Outcomes listed | Faster decisions; productive adversity handling; no existential crises | Published results or strong progress; avoided dead-end projects; career aligned with goals; time well-spent |
| Reasons attached | Having a framework; risks mitigated | None stated |

The 6-month list explains two of its three items. Faster decisions are credited to the scientist having a framework, and the absence of existential crises is credited to risks having been mitigated. Productive handling of adversity is listed without a stated cause.

The 2-year list concerns where the work and the scientist have ended up. Its first item allows two alternatives, so strong progress meets the expectation even if results are not yet published. The remaining three are that dead-end projects were avoided, that the scientist's career is aligned with their goals, and that the time was well spent.

Each list includes one outcome defined by something that does not happen. At 6 months it is an existential crisis, and at 2 years it is a dead-end project. Both lists are expectations that the skill sets out for scientists who use it.